A 25% increase in applicants was reported for jobs whose postings came from a Claude-powered writing tool, and half of the company's clients (50%) had already adopted that tool. These figures appear in Anthropic's case study of Braintrust, an AI-powered recruiting platform, and refer to its job description generator. Chief Product Officer Elena Luneva credited the rise to the descriptions being richer.